# Code review: a tunnel lookup that drops the beta header

A pull request adds a shell step that looks up one MCP tunnel through Get Tunnel, an endpoint of the Claude API's research-preview Tunnels API:

```bash
curl https://api.anthropic.com/v1/tunnels/$TUNNEL_ID \
    -H 'anthropic-version: 2026-10-21' \
    -H "Authorization: Bearer $ANTHROPIC_API_KEY"
```

The author's note reads: "I left out `anthropic-beta` because Get Tunnel marks it optional."

**Reviewer, blocking comment.** Get Tunnel does mark three headers as optional: `anthropic-version` (a string), `anthropic-beta` (an array of AnthropicBeta values) and `anthropic-workspace-id` (a string). That label is misleading for `anthropic-beta`, though. The Tunnels API requires the header `anthropic-beta: mcp-tunnels-2026-06-22`, and Get Tunnel is part of that API, so the value has to be sent. Please add it:

```bash
curl https://api.anthropic.com/v1/tunnels/$TUNNEL_ID \
    -H 'anthropic-version: 2026-10-21' \
    -H 'anthropic-beta: mcp-tunnels-2026-06-22' \
    -H "Authorization: Bearer $ANTHROPIC_API_KEY"
```

**Reviewer, on what is already right.** Passing the API key as a Bearer token in `Authorization` is correct, and so is the URL shape, `GET /v1/tunnels/{tunnel_id}`. Omitting `anthropic-workspace-id` is consistent with its optional status.

**Reviewer, minor comment.** Add a line of explanation above the command saying what `TUNNEL_ID` must contain. It fills `tunnel_id`, the endpoint's only path parameter, which is the tunnel's ID as a string beginning with `tnl_`. A teammate might otherwise supply the tunnel's display name, and the path expects the ID.